**`analytics.summaries.list` and `analytics.users.list` (Anthropic TypeScript SDK, beta)**

`client.beta.organization.analytics.summaries.list({ ...params })` sends GET /v1/organizations/analytics/summaries, and its return type is `BetaAnalyticsSingleDayActivitySummariesPageCursor`. Its sibling `client.beta.organization.analytics.users.list({ ...params })` sends GET /v1/organizations/analytics/users and gives back `BetaAnalyticsUserActivitiesPageCursor`. Both belong to the beta organization analytics resource of the Anthropic TypeScript SDK, and both accept a single object of request parameters.

```ts
client.beta.organization.analytics.summaries.list({ ...params })
// -> BetaAnalyticsSingleDayActivitySummariesPageCursor
client.beta.organization.analytics.users.list({ ...params })
// -> BetaAnalyticsUserActivitiesPageCursor
```